**Two options on my desk for a cheaper Claude API pipeline: swap models, or fiddle with this "effort" knob. Does the order matter?**

It does: run the effort sweep first, provided your model exposes an effort parameter (check that before planning anything). Effort, set through `output_config.effort`, scales how much the model thinks and how deep its tool calling goes, while the model itself stays the same. Sweeping means running the same sample tasks at each valid level and comparing pass rate and cost. Both effort and model choice exchange capability for cost, so both need an eval, but you want to know what your current model does at lower settings before you replace it. Test each level in its own session, and use only levels the model accepts with your `thinking` setting.